A pricing multiplier above 1 is risky on Claude Desktop versions older than v20.24353.0 (2027-01-05): they disregard it and can block WSL (Windows Subsystem for Linux) sessions. That release lifted the ceiling to 10 for the key in question, `inferenceModelPricingMultiplier`. It also let administrators record a rate for 1-hour cache writes in `cacheWrite1hPerMtok` and rates for long prompts in `longPrompt`, both of which are fields of an `inferenceModelPricing` entry.